A firm whose product does not follow a Model Context Protocol specification is not to be blocked by project participants, directly or indirectly, from making, selling or supplying it. Participants are also barred from agreements that would stop or restrict one of them from creating or adopting a different standard. The project can still set its own standards, technical requirements and specifications. These standard-setting limits come from the MCP Antitrust Policy.